**Endpoints for the Anthropic managed Claude offering on Google Cloud?**

Two were available when Anthropic announced general availability of Claude Models on Google Cloud (Anthropic managed) on October 22, 2026: US and Global. Anthropic described these as the endpoints "currently available," so the list reflects that date. For customers with strict regional data residency requirements, Anthropic says the other path, Claude Models on Google Cloud (Google managed), remains the best choice. Google is the data processor in that offering, whereas Anthropic operates the Anthropic managed service and acts as its data processor.